**Checklist: a contractor leaves your Anthropic organization (Claude Admin API)**

When someone leaves, four resources of the Claude Admin API are worth checking. The Admin API manages the organization itself and does not send messages. It appears under `client.beta.organization` in SDK releases from August 26, 2026 on, and under `ant beta:organization` in the `ant` CLI. SDK names below use Python spelling.

1. **Workspace membership.** Each workspace keeps its own member list at `/v1/organizations/workspaces/{id}/members`. The accessor `client.beta.organization.workspaces.members` offers `add`, `list`, `update` and `remove`, mirrored by `ant beta:organization:workspaces:members add|list|update|remove`. Use it when the person is leaving one workspace.
2. **Organization membership.** Members of the organization as a whole are called users in the path: `/v1/organizations/users`. Find the person with `client.beta.organization.users.list`, then call `remove`; `update` is the third method. The shell form is `ant beta:organization:users list|update|remove`.
3. **Invites.** Look through `/v1/organizations/invites` for an invite that is no longer wanted. `client.beta.organization.invites` has `create`, `list` and `delete`, as does `ant beta:organization:invites`.
4. **API keys.** Review `/v1/organizations/api_keys` with `client.beta.organization.api_keys`, whose methods are `list` and `update`. The CLI spells the resource with a hyphen: `ant beta:organization:api-keys list|update`.

Searching behaves differently in the two tools. In Python, `limit` is a page size and the iterator fetches further pages automatically:

```python
for member in client.beta.organization.users.list(limit=10):
    print(member)
```

On all four of these CLI lists, `--limit` caps the results instead, so `ant beta:organization:users list --limit 10` returns at most ten members and can miss the person being sought.